**How to give a Claude Managed Agents agent access to selected websites**

The `web_search` and `web_fetch` tools run on Anthropic's servers rather than in the session's sandbox container. Even so, when the session's environment uses `limited` networking (the deny-by-default policy), the environment's `allowed_hosts` list governs them as well.

1. **Decide whether the job needs the web.** If it does not, turn both tools off with `enabled: false` and stop here.
2. **List the sites in the environment's `allowed_hosts`.** A `web_fetch` call for a URL on an unmatched host gives the agent an error result, and `web_search` drops results from unmatched hosts.

```json
{
  "networking": {
    "type": "limited",
    "allowed_hosts": ["example.com", "*.example.com"]
  }
}
```

   Both entries are needed to cover a domain together with its subdomains. The bare name `example.com` matches only itself, and `*.example.com` matches every subdomain but not the bare domain.

3. **List the same sites in the tool's `allowed_domains`,** or set `blocked_domains` to shut particular sites out.
4. **Put the tool settings in the right place.** The fields `enabled`, `allowed_domains` and `blocked_domains` belong on the tool's `configs` entry in the agent toolset. `allowed_hosts` belongs in the environment's `networking` block.
5. **Review what the sandbox can now reach.** Any host added to `allowed_hosts` so that the web tools can use it is open to the sandbox too. In the example above, code in the container can also contact `example.com` and its subdomains.